**Q: Our service runs Python 3.9 with Pydantic v1. My understanding is that `anthropic` v1 forces us onto Pydantic v2 but Python can stay put. Correct?**

It's the other way around. Version 1 of the Anthropic Python SDK raised the minimum supported Python version from 3.9 to 3.10, so your interpreter has to move to 3.10 or later. Pydantic can stay where it is: Pydantic v1 and Pydantic v2 both remain supported in SDK v1. The Python version is the only environment requirement that changed in the upgrade from `0.x`, and nothing else about your environment needs adjusting. Your code may still need edits for the release's breaking changes, such as the move from `httpx` to `httpx2`.